Triggering a hover state on a web page, such as a tooltip or a dropdown, takes moving the pointer without a click. The README for browser-use-demo, the Playwright-based Browser Automation Demo in Anthropic's claude-quickstarts repository, says the demo has an action that is similar in function to `mouse_move` for this purpose. That action is named `hover`.